**Invalid cursors in MCP caching**

An invalid cursor, in the Model Context Protocol (MCP), is a pagination cursor that no longer works, for example one that was valid earlier but now causes the server to return an error. The 2026-07-28 specification gives clients a two-part response. The client SHOULD discard every cached page of that list, and it SHOULD re-fetch the list from the beginning. This differs from ordinary expiry, where a stale page is simply requested again with its own cursor.